A scholarship-matching site moved its API keys to a partner university's organization, and now each eligibility sheet passed by link comes back with `organization_media_urls_disabled`. The links still open in a browser. That error code points to a setting, not a broken address: an organization admin can turn off PDFs by URL in the Claude Console, after which any request referencing a PDF by URL fails this way. Claude's PDF support still accepts the file through another source, either base64 data or a Files API `file_id`. The Python change for base64, with `pdf_url` holding the link:

```python
import base64
import httpx2

pdf_data = base64.standard_b64encode(
    httpx2.get(pdf_url, follow_redirects=True).content
).decode("utf-8")

block = {
    "type": "document",
    "source": {"type": "base64", "media_type": "application/pdf", "data": pdf_data},
}
```

Sheets that are large or reused suit `file_id` better.